A principal investigator has five minutes between clinic visits and wants the key numbers of a protocol draft without opening any files.

The clinical-trial-protocol skill in Anthropic's anthropics/healthcare repository covers this at the end of Step 4, the step that writes the operational and statistical sections. It tells Claude to display a concise summary containing the intervention name, protocol version and date, the completion status, the sections generated, the operations file with its size, the sample size results, a DRAFT disclaimer, and the next step of proceeding to Step 5.

The skill's example summary presents the sample size results in this form:

```
📊 Sample Size Calculation:
  • Primary Endpoint: [Endpoint name]
  • Sample Size Per Arm: [n_per_arm]
  • Total Enrollment Target: [adjusted_n_total]
  • Power: [power]%, Alpha: [alpha]
```

From those lines the investigator can read the endpoint, group size, total enrollment, power and alpha at once.